Priya runs operations for a small tutoring company. She has written a server that should be told whenever a lesson's live stream becomes available, but Zoom has never sent it anything.

Her app has to subscribe to RTMS events, the webhooks Zoom sends when an RTMS stream is ready and when it ends. The RTMS webhooks reference in the partner-built Zoom plugin (anthropics/knowledge-work-plugins) gives these steps for a Zoom Marketplace General App, which covers meetings and webinars:

1. Open the app settings.
2. Go to **Features** → **Access**.
3. Choose **Enable Event Subscription**.
4. Click **Add Event Subscription**.
5. Enter the webhook endpoint URL.
6. Search "rtms" and select the events she needs.
7. Click **Done**, then **Save**.

The URL in step 5 is the address of her own server, where Zoom will deliver the events.